Pasting the URL from your browser's address bar can leave recipients unable to open a Claude Code session, since that address may not match the real share link. The same happens with an old **Public** link after you stopped sharing and shared once more, because doing so produces a different link. Both are cases of an invalid link, and the remedy is to open **Share**, copy the link it shows now, and pass that along.